An accountant named Rafael approves an extra permission in his firm's assistant, yet the export is refused again. The assistant asks for approval again, and again, until he closes the window. The developer, Ingrid, finds that her retry loop has no exit.

Her assistant is a Model Context Protocol (MCP) client on an HTTP transport, and it performs step-up authorization: after a scope error such as `insufficient_scope`, it obtains a new access token with more scopes. The MCP authorization specification (version 2026-07-28) sets a boundary on the last step of that flow. After (re-)authorization, the client retries the original request with the new authorization no more than a few times. If the request still fails, the client treats the result as a permanent authorization failure. Ingrid caps the attempts at a small number of her choosing, then has the assistant stop and tell Rafael the export is not authorized.